Legal hold, privilege protection and data-privacy review should proceed at the same time as access setup when a legal organization prepares to pilot Claude. That same stage is when the team needs to configure its enterprise controls, namely custom data retention, audit logs, single sign-on (SSO) and SCIM user provisioning. Anthropic places both the controls and this parallel governance scoping in Phase 1, "Lay the foundation," of its Claude for legal adoption roadmap.